Invoices from hundreds of suppliers flow through a bookkeeping tool that asks Claude to pull out line items. Years of tuning left each request with three habits: it starts Claude's answer with an opening brace, it requires a call to a ledger tool, and it adjusts how random the wording is. After the model ID changes to `claude-sonnet-5-6`, the API answers with a 400 error.

All three habits are suspects. On Claude Sonnet 5.6, certain request settings can return a 400 error, and these include prefill (writing the start of Claude's reply yourself), forced tool use (requiring a tool call), and sampling parameters (settings that shape how output is sampled). Those three are examples, so other settings may be involved as well. The developer should check each setting in the request against the "Request requirements" part of the Claude Sonnet 5.6 migration guide before rewriting any prompt text.